**Reference card: the `multiagent_20261001` block, key by key**

In Claude Managed Agents (beta), a coordinator agent delegates to other agents through its `multiagent` setting. The Python SDK sets the `managed-agents-2026-04-01` beta header automatically on `client.beta.agents.*` and `client.beta.sessions.*` calls, and multiagent needs no extra header. This block belongs to a research lead that sends bulk reading to a cheaper worker:

```python
multiagent={"type": "multiagent_20261001",
            "subagents": {"type": "enabled", "predefined_agents": [worker.id, {"type": "self"}],
                          "inline_agents": {"type": "disabled"}},
            "workflows": {"type": "enabled", "predefined_agents": [worker.id],
                          "inline_agents": {"type": "disabled"}}}
```

| Key | Governs | `predefined_agents` | `inline_agents` |
|---|---|---|---|
| `subagents` | Subagent threads, each a context-isolated event stream with its own history | The worker and `{"type": "self"}` | Disabled |
| `workflows` | Workflow runs, for work with many pieces | The worker only | Disabled |

**Two independent halves.** Each key carries its own `"type": "enabled"`, its own agent list and its own `inline_agents` setting. The worker's ID is therefore written twice, once for threads and once for runs.

**`{"type": "self"}`.** This entry lets the lead spawn a copy of itself as a thread. It is absent from the `workflows` list, which names only the cheaper worker.

**`worker.id`.** The value comes from the agent object returned by `client.beta.agents.create(...)`, so creation order matters. Create the "Web researcher" on `model="claude-haiku-5-5"` first, then create the "Research lead" on `model="claude-opus-5-6"` with the block above. A roster entry is only a reference: the worker runs on its own `model`, `system` and `tools`, and its tokens are billed at its own model's rates.